Meeting reports for a particular Zoom user come from a GET request that places the user's ID in the path, `/report/users/{userId}/meetings`, an operation the Zoom Meetings API names `reportMeetings`. For active or inactive host reports, the request goes to the shorter `/report/users` path, named `reportUsers`. The partner-built Zoom plugin in the anthropics/knowledge-work-plugins repository lists the pair in `meetings.md`, with `https://api.zoom.us/v2` as the base URL.

```text
meeting reports for a user      GET /report/users/{userId}/meetings  reportMeetings
active or inactive host reports GET /report/users                    reportUsers
```